**After the launch is over**

During a product launch, Ravi, an engineering manager, would like a chart of adoption numbers posted in his team's Slack channel each morning. He hesitates, since the launch lasts only a few weeks and he does not want a daily post that nobody can turn off afterwards. He also expects to forget what he set up.

Scheduled work in Claude Tag is not permanent. A recurring metrics report, which is a chart with a short answer posted in Slack on a schedule, takes one message to `@Claude` to create. That scheduled work can be listed later, so Ravi can see what is running, and it can be cancelled later, so he can stop the morning report once the launch ends.